Borrowing one model's discount to forecast caching savings for another model gives an unreliable number on the Claude API. Cached input is always cheap relative to base input, but how cheap depends on which model handles the request. The value in question is the cache-read rate, the price of reading tokens from the prompt cache. Anyone sizing the benefit of prompt caching should look that rate up on the Pricing page for the exact model in use before doing the arithmetic.